A subprocessor joins through a signed data processing agreement yet appears on no list. A privacy impact assessment clears a new category of data. A triage result allows a new use case on condition of a disclosure, and the privacy policy has not yet made that disclosure. In each case practice has advanced while the policy has lagged. Anthropic's policy-monitor skill, in the privacy-legal plugin, uses these three cases to illustrate its claim that policy drift always runs in that one direction.